Keeping a refused turn out of the history takes one branch after the stream closes. This Python example for the Claude Messages API streams from `claude-opus-5-6`, fetches the final message, and then either removes the last entry and prints a notice or saves the assistant's content.

```python
client = anthropic.Anthropic()
messages: list[anthropic.types.MessageParam] = [
    {"role": "user", "content": "Explain bounds checking in C."}
]

with client.messages.stream(
    model="claude-opus-5-6", max_tokens=1024, messages=messages
) as stream:
    for text in stream.text_stream:
        print(text, end="", flush=True)
    response = stream.get_final_message()

if response.stop_reason == "refusal":
    messages.pop()
    print("\n[This response was stopped. Try rephrasing your message.]")
else:
    messages.append({"role": "assistant", "content": response.content})
```

The test that picks the branch, `response.stop_reason == "refusal"`, detects a streaming refusal, in which a safety classifier stopped the response.